**To find our heaviest Claude users I planned to download all usage rows and sort them myself. Is there a server-side way?**

The Usage and Cost Analytics API (beta) already ranks its results. The metric named in `order_by` ranks rows across the whole range you query, and the largest come first by default. On the usage endpoint that metric is `total_tokens` unless you choose another, such as `requests`. In the Python SDK:

```python
import anthropic

client = anthropic.Anthropic()

rows = client.beta.organization.analytics.usage.list(
    starting_at="2026-09-01T00:00:00Z",
    ending_at="2026-10-01T00:00:00Z",
    group_by=["actor"],
    order_by="requests",
)

for row in rows:
    print(row.group.actor, row.usage.requests)
```

The first row printed is the actor, meaning the identity that requests are attributed to, with the most requests. Sending `order=asc` reverses the ranking so the smallest rows lead.